Kapa.ai is a technology company that turns a technical knowledge base into a production-ready AI assistant. Anthropic's October 14, 2024 announcement reported that Kapa.ai used the prompt improver in the Anthropic Console to migrate multiple critical AI workflows to Claude. Co-Founder Finn Bauer said: "Anthropic's prompt improver streamlined our migration to Claude 3.5 Sonnet and enabled us to get to production faster."